**Fetching an API key's details from the command line**

Two values are needed to inspect an API key in a Claude Platform organization from a terminal. One is the ID of the key being inspected, which goes in the URL. The other is an Admin API key, which goes after `Bearer` in the `Authorization` header.

```bash
curl https://api.anthropic.com/v1/organizations/api_keys/$API_KEY_ID \
    -H 'anthropic-version: 2026-10-21' \
    -H "Authorization: Bearer $ANTHROPIC_API_KEY"
```

Here `anthropic-version` is optional. This curl command invokes the Admin API endpoint named Retrieve API Key.